# Pre-Merge Checklist: OpenTelemetry Tracing in a TypeScript Project That Calls Claude

Run through these items before merging a change that traces Anthropic TypeScript SDK calls with console output.

**1. Imports come from the right packages.** Besides `@anthropic-ai/sdk`, the setup draws on four:

- `context`, `propagation` and `trace` come from `@opentelemetry/api`.
- `AsyncLocalStorageContextManager` comes from `@opentelemetry/context-async-hooks`.
- `CompositePropagator`, `W3CBaggagePropagator` and `W3CTraceContextPropagator` come from `@opentelemetry/core`.
- `ConsoleSpanExporter`, `SimpleSpanProcessor` and `TracerProvider` come from `@opentelemetry/sdk-trace`.

**2. All three global setters are called.** Search for `trace.setGlobalTracerProvider`, `context.setGlobalContextManager` and `propagation.setGlobalPropagator`. A full setup contains each one.

**3. The provider is registered early enough.** The tracer provider must be in place ahead of the first SDK call that you expect to see traced.

**4. The content mode is nested correctly.** If the client sets one, it belongs under `traces`:

```typescript
const client = new Anthropic({
  openTelemetry: { traces: { contentMode: "content" } },
});
```

**5. Conversation IDs are in the second argument.** A conversation ID tags a single call, and it travels in the request options that follow the object holding `model`, `max_tokens` and `messages`:

```typescript
const message = await client.messages.create(
  {
    model: "claude-opus-5-6",
    max_tokens: 1024,
    messages: [{ role: "user", content: "Hello, Claude" }],
  },
  { openTelemetry: { conversationId: "conv_42" } },
);
```

Items 4 and 5 both use the name `openTelemetry`, so confirm the location of each: the content mode on the constructor, the conversation ID on the call.